"URL must be on `github.com`" is roughly what a developer at a language-learning app reads after attaching a repository from a newly acquired company's Git server. Puzzled, since agents already use the company's own Git host daily, she starts planning a mirror on GitHub.

The mirror isn't needed. A self-hosted Claude Managed Agents server answers with a `400` whenever a repository URL is on a host missing from `git.allowed_hostnames`, the setting that lists permitted Git hosts. The text of that error names `github.com` even on a server whose list holds other hosts, so the message doesn't describe the actual list.

The fix is to add the new host to `git.allowed_hostnames` (environment variable `CMA_GIT__ALLOWED_HOSTNAMES`) and restart the servers. The hostname must match exactly, because an entry doesn't cover subdomains, and a port other than 443 must be named, as in `git.example.com:8443`.